**Which beta and version values go with archiving a deployment**

Archiving a Claude Managed Agents deployment is a beta operation in the Claude API. Anthropic's sample calls use one pair of header values on all three platforms shown: the direct Claude API, Claude Platform on AWS and Google Cloud (Anthropic managed). For `POST /v1/deployments/{deployment_id}/archive`, that pair is:

```
anthropic-beta: managed-agents-2026-04-01
anthropic-version: 2026-10-21
```